**Organization plugin endpoints and their Rust methods**

Two URL paths cover the five core organization plugin operations in anthropic-sdk-rust, Anthropic's Rust SDK. At `/v1/organizations/plugins`, a `GET` is `list(PluginListParams)`, yielding `Page<BetaPlugin>`, and a `POST` is `create(PluginCreateParams)`, yielding `BetaPlugin`. At `/v1/organizations/plugins/{plugin_id}`, a `DELETE` is `delete(PluginDeleteParams)`, yielding `BetaDeletedPlugin`, while `GET` is `retrieve(PluginRetrieveParams)` and `POST` is `update(PluginUpdateParams)`, both yielding `BetaPlugin`. All five methods are reached through the beta resource `client.beta().organization().plugins()`.

```rust
// l: PluginListParams, u: PluginUpdateParams, d: PluginDeleteParams
let page = client.beta().organization().plugins().list(l).await;
let updated = client.beta().organization().plugins().update(u).await;
let deleted = client.beta().organization().plugins().delete(d).await;
```